**Launching Claude Code through WSL, npx or a full path in JetBrains IDEs**

A developer on WSL can have a JetBrains IDE start Claude Code with this line, where `Ubuntu` must be swapped for the actual distribution name:

```text
wsl -d Ubuntu -- bash -lic "claude"
```

Other setups might use `npx @anthropic-ai/claude-code`, the full path `/usr/local/bin/claude`, or plain `claude`. All of these go into one field of the Claude Code plugin: open **Settings → Tools → Claude Code [Beta]** and fill in **Claude command**.